**`BetaMemoryTool20250818Command` (Claude Platform, beta Messages API)**

`BetaMemoryTool20250818Command` is a union of six memory tool commands in the beta Messages API. Each member has a `command` field that serves as its command type identifier. The six values are `"view"`, `"create"`, `"str_replace"`, `"insert"`, `"delete"` and `"rename"`, and each has its own object type.

```
"view"         BetaMemoryTool20250818ViewCommand
"create"       BetaMemoryTool20250818CreateCommand
"str_replace"  BetaMemoryTool20250818StrReplaceCommand
"insert"       BetaMemoryTool20250818InsertCommand
"delete"       BetaMemoryTool20250818DeleteCommand
"rename"       BetaMemoryTool20250818RenameCommand
```